**A missing row in `/config`**

Aisha, a QA engineer, remembers flipping a switch in Claude Code's `/config` menu to control the agent-based workflows Claude writes. In her team's new repository, that row is nowhere to be found.

The row is **Dynamic workflows**. Toggling it writes `enableWorkflows` to her user settings, `~/.claude/settings.json`. Toggling back to her plan's default removes the key again; that default is on, except on the Pro plan, where it's off.

Claude Code hides the row while a source other than her user settings sets `enableWorkflows`, or sets `disableWorkflows` to `true`. Aisha checks the project's `.claude/settings.json` and finds the cause:

```json
{
  "disableWorkflows": true
}
```

The repository's `.claude/settings.local.json` and her organization's managed settings are other sources that could hide the row in the same way.